The interactive MCP setup wizard was added to Claude Code in version 0.2.32 on April 2, 2025. Running `claude mcp add` opened a step-by-step interface for adding MCP (Model Context Protocol) servers. The wizard did not remain the preferred route: version 0.2.108, released on May 13, 2025, deprecated the wizard interface in favor of other MCP commands.

```
claude mcp add
```